**`.mcp.json` in a Claude Code plugin**

`.mcp.json` is the file at the root of a Claude Code plugin that declares the plugin's MCP servers. An MCP server gives Claude tools from an external system. Each server is an entry under the `mcpServers` key:

```json
{
  "mcpServers": {
    "db": {
      "command": "node",
      "args": ["${CLAUDE_PLUGIN_ROOT}/server.js"]
    }
  }
}
```

The `db` entry starts a local server by running `node` on `server.js`, a script that ships inside the plugin. When the plugin is named `my-plugin`, the `/mcp` list shows this server as `plugin:my-plugin:db`.